**Decision guide: does Duende Agent Skills match your task?**

The Claude plugin marketplace on claude.com lists a plugin named Duende Agent Skills (`duende-skills`). Its description reads: "Duende development skills and agents for Claude Code — covering OAuth/OIDC protocols, IdentityServer, token management, ASP.NET Core authentication/authorization, BFF patterns, and secure identity architecture". Two questions show whether the plugin fits a given piece of work.

*Which tool are you working in?* The description names Claude Code as the product that the plugin's skills and agents are made for.

*Is the task one of the listed topics?* Compare your work with the stated coverage:

- A developer working with OAuth or with OIDC (OpenID Connect) falls under the protocol coverage.
- Someone building on IdentityServer is working on a topic that the description names directly.
- Work on handling tokens corresponds to the token management topic.
- An ASP.NET Core project that needs authentication (verifying identity) or authorization (controlling access) matches the ASP.NET Core entry, which includes both.
- A team using a BFF (backend for frontend) design is working within the BFF patterns topic.
- Planning how an identity system is structured falls under secure identity architecture.

When the tool is Claude Code and the task is Duende development in one or more of these six areas, it lies within the scope that Duende Agent Skills claims. The listing is at https://claude.com/marketplace/plugins/duende-skills.